**Q: Why make reviewers chase extra tooling work on the Anthropic Terraform provider? The human already found the bug.**

REVIEW.md in anthropics/terraform-provider-anthropic gives its reason in one sentence: "A break that review finds and the tooling never learns is one a user finds next time." For that reason, when CI's `breaking-changes` job misses a break, the reviewer asks for a check in `tools/tfcompat`, the tool behind that job, along with a row in its mutation table. If the job cannot see the class because it happens while talking to the API, the reviewer asks for a provider test. The same file calls compatibility "the thing this repository can least afford to get wrong", since people apply configurations and state they wrote months ago, unattended.